Forgetting a required parameter in a message request shows up as a compile error in the beta Anthropic Rust SDK, before the program can call the Claude API. Each request parameter is set by calling its own method in a chain, for example `.max_tokens(1024)` or `.model(Model::ClaudeOpus5_6)`. The builder that provides these methods and enforces the required ones comes from `MessageCreateParams::builder()`.